Dynamic workflows, subagents and the advisor each have a best-fit situation in Claude Managed Agents (beta). A dynamic workflow, a program that the agent writes to run many agents in the background, fits most work needing more than one agent. Subagents, which take delegated tasks, fit when the agent must follow up after a report or needs specialists that you list, with their own system prompts and tools. An advisor model fits when one agent should do the work with outside judgment at key moments; Amazon Bedrock has no advisor models.